Picking your own backup models for Claude refusals, and having a conversation stay with the model that finally replied, is one reason to handle retries in the SDK. Another is convenience: one configuration on the client covers every request it makes. A last reason is necessity, when an SDK user's model or platform is one where the API can't do the retry. Any of these needs points to client-side fallback, which is SDK middleware and is in beta.